**Q: We started claiming the personal accounts on our company domain, and I'd like to follow what happens to that claim. What should I watch for in the activity feed?**

A: Three Compliance API types in `GET /v1/compliance/activities` cover it. `domain_claim_initiated` marks the start: a domain capture claim over personal accounts on verified domains. `domain_claim_deadline_updated` means the migration deadline of a pending claim was moved, either later or earlier, by Anthropic staff or by an automated process. `domain_claim_cancelled` means a pending claim was cancelled before it took effect, so the personal accounts on the claimed domains will no longer be migrated or deactivated at the claim's deadline. Because a deadline can move in either direction, don't read an update as an extension by default.